**Our nightly job lists models, submits a batch, then fetches cost data. How much of that ports to Claude on Bedrock's `bedrock-runtime`?**

None of those three Anthropic endpoints carries over. Amazon Bedrock's `bedrock-runtime` endpoint, which serves the `InvokeModel` and `Converse` APIs, does not support these Claude API endpoints:

- Message Batches
- Models
- Admin
- Compliance
- Usage and Cost

Your listing step (Models), batch step (Message Batches) and reporting step (Usage and Cost) all need redesigning. The Messages API is supported, so the individual requests to Claude can still be sent. Bedrock's invocation logging service can log the prompts and completions associated with your usage.